**We use custom model aliases on our LLM gateway. How do I keep Claude Code's handling of context window and effort stable when developers upgrade?**

Two approaches work behind a gateway. You can route Anthropic model IDs at the gateway, so developers use those IDs instead of a custom name. Or you can keep the alias and add a `modelOverrides` entry that maps the Anthropic model ID to it. Note the direction: the entry goes from the Anthropic ID to your alias, such as `prod-opus`. Without either, an ID that the installed Claude Code version doesn't recognize runs on default assumptions for adaptive reasoning, the effort parameter, and the context window, and an upgrade can change those assumptions with no error. On a cloud provider connection, declaring a pinned model's capabilities is another option.